A food-truck owner wants a terminal script that picks between two bulk suppliers and displays Claude's reasoning above the verdict. Streaming thinking summaries with the Claude API's Python SDK does this in one request:

```python
import anthropic

client = anthropic.Anthropic()

prompt = "50 lb of onions for $38, or 20 lb for $16 with 10% off. Which is cheaper per pound?"

with client.messages.stream(
    model="claude-opus-5-6",
    max_tokens=16000,
    thinking={"type": "adaptive", "display": "summarized"},
    messages=[{"role": "user", "content": prompt}],
) as stream:
    for event in stream:
        match event.type:
            case "content_block_start":
                print(f"\n[{event.content_block.type}]")
            case "content_block_delta":
                delta = event.delta
                match delta.type:
                    case "thinking_delta":
                        print(delta.thinking, end="", flush=True)
                    case "text_delta":
                        print(delta.text, end="", flush=True)
```

Setting `display` to `"summarized"` requests the summary. Every block gets a bracketed label when it starts, and summary text and answer text print from separate branches. With Claude Opus 5.6, the summary prints after a pause because it arrives once reasoning ends. If Claude skips thinking, the first label is `[text]`.